**Symptom: the turn is over but the reply still looks unfinished**

If your interface builds replies from Claude Agent SDK partial message events and one keeps showing as in progress after the turn has ended, update the SDK. Older bundled Claude Code releases could finish a turn without sending `message_stop` when the stream had been cut mid-message, for example by an interrupt or a dropped connection, and the interface never saw the message close. That behavior applies to releases before Claude Code v2.1.290.